`CacheControl`, a field of `anthropic.BetaTextBlockParam`, is where a Go tool marks its output for prompt caching under the Claude API's beta tool runner, the SDK helper that runs tools when Claude calls them. The field belongs to the inner text block that the tool's handler returns. The outer `tool_result` block, which carries that content back to Claude, has a `cache_control` of its own, but the Go runner does not currently let a program set it.

```go
return anthropic.BetaToolResultBlockParamContentUnion{
	OfText: &anthropic.BetaTextBlockParam{
		Text:         fmt.Sprintf("Found 3 documents matching: %s", input.Query),
		CacheControl: anthropic.NewBetaCacheControlEphemeralParam(),
	},
}, nil
```